A game studio's tools programmer wrote her own subagent for Claude Code, and since then the studio's monitoring shows more failed and declined requests. She can't tell whether her helper, the main conversation or compaction is behind them, and a colleague blames fast mode.

Two attributes in Claude Code's OpenTelemetry data answer both questions. They appear on `claude_code.api_error`, logged when an API request fails, and on `claude_code.api_refusal`, logged when a request returns `stop_reason: "refusal"`. The `query_source` attribute names the subsystem that issued the request, with values such as `"repl_main_thread"`, `"compact"`, or `"agent:custom"` for a user-defined subagent. The `speed` attribute reads `"fast"` when fast mode was active and `"normal"` otherwise.

She filters both events on `"agent:custom"` to isolate user-defined subagents, then splits the counts by `speed` to test the colleague's theory.